A yoga instructor named Priya is adding a new offering, a recorded beginner course, alongside the classes she already sells. She would like an AI assistant to help her set up the new item in her payments account and check what items are already there, so she avoids entering the same thing twice.

The PayPal MCP server in the Claude marketplace lists three product tools: `create_product`, `list_product` and `show_product_details`. Their names line up with Priya's three needs. `list_product` matches seeing what already exists, `show_product_details` matches looking closely at one item, and `create_product` matches adding the new course. Note that the listing tool is spelled in the singular, `list_product`. The server enables AI agents to interact with the PayPal platform, and its marketplace page, titled PayPal, has an "Add to Claude" button.